**My commit to claude-cookbooks got stopped by a hook. Is that expected?**

Yes, if you installed the repository's pre-commit hooks, which are checks that run automatically before each commit. The Claude Cookbooks contributing guide has you set them up once, as part of development setup:

```bash
uv run pre-commit install
# Or: pre-commit install
```

From then on, every commit triggers two jobs: formatting code with ruff, the Python linter and formatter the project uses, and validating notebook structure. A failing hook is handled simply. Read what it reported, fix those issues, and run your commit again.